**Can we use our own encryption keys with Claude's Microsoft 365 add-ins? And what about our Purview labels?**

Both are covered on Claude Enterprise plans. A security team can encrypt data from the Claude add-ins for Microsoft 365 (the add-ins for Excel, PowerPoint, Word and Outlook) with customer-managed keys, which are encryption keys that the customer manages.

The second control applies if your organization uses Microsoft Purview. In that case you can choose which sensitivity labels are off limits. Anthropic described both options on December 16, 2026 as controls for security teams, together with session review through the Compliance API and activity streaming to an OpenTelemetry collector.